Sample "good" interactions are example exchanges between a customer and the assistant, written into a Claude customer support prompt to guide Claude's responses. Anthropic recommends adding at least 4–5 of them once the static content, meaning the fixed company and product information, has been written. The Acme Insurance chatbot example, built in Python on the Claude API, includes five such exchanges and stores them in a string named `EXAMPLES`.